**Budget and income material for trying the Excel demo**

Sample data comes with the Excel demo agent in the anthropics/claude-agent-sdk-demos repository, stored as two CSV files in the `excel-demo/agent` folder. Income data is found in `Income_Tracker.csv`, and budget data is found in `Budget_Tracker.csv`. For budget tracking in code, the folder also supplies a template written in Python, under the name `budget_tracker_template.py`.